**Q: I've always set `tool_choice` when I need Claude to call a tool. Any reason not to do that with adaptive thinking switched on?**

There is one. In a Claude Messages API call with adaptive thinking (`thinking={"type": "adaptive"}`), forcing a tool call through `tool_choice` suppresses the thinking pass.

That is why the Sonnet decider in the Claude Cookbook's "Cost Optimization on the Claude API" (August 9, 2026) leaves `tool_choice` unset. It asks for the call in the system prompt instead: "Take exactly one action via the tools provided." Because nothing forces the call, the Python code handles a response without one:

```python
verdict = next((TERMINAL[b.name] for b in r.content if b.type == "tool_use"), "NONE")
```

Here `r` is the API response and `TERMINAL` maps tool names to verdicts.